**Which platforms offer Claude Managed Agents right now, and is it ZDR-eligible on them?**

Four platforms offer it, all in beta: the Claude API, Amazon Bedrock, Claude Platform on AWS, and Claude Models on Google Cloud (Anthropic managed). The beta header is `managed-agents-2026-04-01`.

As for zero data retention (ZDR), Claude Managed Agents is not eligible. Sessions are stateful resources, and their transcripts persist until you delete them. There is a single exception, which is self-hosted Managed Agents under Legacy ZDR. Outside that arrangement, treat a session's transcript as stored data that remains until you remove it yourself.